To place self-hosted Claude Managed Agents sandboxes on reserved Kubernetes nodes under the standard `runc` runtime, a definition must select the nodes labeled `cma.anthropic.com/sandbox-node=true` and tolerate their `NoSchedule` taint. It must also name `runc` as the handler. This RuntimeClass does all three:

```yaml
apiVersion: node.k8s.io/v1
kind: RuntimeClass
metadata:
  name: runc
handler: runc
scheduling:
  nodeSelector:
    cma.anthropic.com/sandbox-node: "true"
  tolerations:
    - key: cma.anthropic.com/sandbox-node
      operator: Equal
      value: "true"
      effect: NoSchedule
```

Save it under the name `runc.yaml`, then run `kubectl apply -f runc.yaml`.